Data engineer Adaeze is defining typed classes for agent memory events that she loads into a warehouse. She wants to reuse one class for edits to a memory document and for the scrubbing of old versions, and needs to know which columns can be empty.

In the Claude Compliance API feed (`GET /v1/compliance/activities`), the two records differ. `platform_memory_version_redacted`, logged when a historical version's content is scrubbed, has three required ID fields:

- `memory_id`: tagged ID of the memory the version belongs to, e.g. `"mem_01HX..."`
- `memory_store_id`: the memory store
- `memory_version_id`: tagged version ID, e.g. `"memver_01HX..."`

Its `workspace_id` is optional. On `platform_memory_updated`, logged when a document's content or path changes, `memory_version_id` is optional and may be null. A shared class must therefore allow a missing version ID. A class dedicated to redactions can treat it as mandatory.